Two Kubernetes installs at a drone surveying firm need new signing authorities. One had its authority generated at setup, and the other uses one the firm supplied. The developer wants a single check for both.

Helm installs of a Claude Enterprise MCP tunnel use the same chain in both certificate authority (CA) procedures. The `&&` links hold back the restart unless verification succeeds:

```bash
kubectl -n mcp-tunnel get secret mcp-tunnel -o jsonpath='{.data.tls\.crt}' | base64 -d |
  openssl verify -no-CApath -no-CAstore -CAfile ca.crt &&
  kubectl -n mcp-tunnel rollout restart deployment/mcp-tunnel &&
  kubectl -n mcp-tunnel rollout status deployment/mcp-tunnel
```

Only the origin of `ca.crt` differs. For your own CA, run it from the directory with the new file you created. For a setup-created CA, extract it first, which overwrites any `ca.crt` in the current directory:

```bash
kubectl -n mcp-tunnel get secret mcp-tunnel -o jsonpath='{.data.ca\.crt}' | base64 -d > ca.crt
```

If the check doesn't print `OK`, revoke nothing.